Dev, a site reliability engineer, approves one permission prompt after another in Claude Code. He has begun keeping a tally on paper to decide whether changing how he works would be worthwhile.

The `/insights` command can supply a figure. It analyzes recent Claude Code sessions on his machine and writes an HTML report, and that report can include an estimate of how many permission prompts auto mode could have handled across those sessions. Two conditions apply: auto mode has to be available to the session, and his recent sessions must have mostly run without it. Even then the report can include the estimate, not always will, and the number is an estimate. Dev runs `/insights` at the prompt and looks for it in the report alongside the friction points and suggestions.